**winget installation support**

Windows Package Manager, known as winget, became a supported installation type in Claude Code 2.1.2, released on January 9, 2026. The support had two parts: Claude Code automatically detected a winget installation, and it provided update instructions for that kind of install. The addition is relevant to people running Claude Code on Windows.